Node.js '18.x' is the version used by default when `anthropics/claude-code-base-action` runs Claude Code in GitHub Actions. A workflow that wants another release, such as '20.x' or '22.x', can add an entry to the step's `env` block. The Claude Code Base Action reads this choice from an environment variable named `NODE_VERSION`.

```yaml
env:
  NODE_VERSION: "20.x"
```